Evidence links on a custom hillclimb results page connect every number to what backs it. In a hillclimb, a Claude app is changed and re-scored against an eval each round. On a page built beyond `report.html`, each cell links to its trace file wherever such a file exists. Each round also displays the first line of its `change.md`, the file describing that round's change, together with the round's diff.